Revocation of an app integration cuts off a compromised or retired app that uses App Attest with the beta Claude for Foundation Models Swift package. On the Claude Console's App integrations page, whose list spans every workspace in the organization, open **More actions** at the end of the row, select **Revoke** and confirm. The step is permanent and applies to all bundle IDs in the integration. Outstanding tokens are revoked and devices can't obtain new ones. Regaining access means creating a new integration and updating the app with its client ID.